Doppel's Applied Cyber team is a group of red-team and blue-team specialists that maintains the data the phishing defense company uses to pick models by testing them. For each main workload, the team keeps a golden dataset of labeled examples and a sealed holdout set that models are never tuned against. On high-volume work such as alert triage, an accuracy bar is set first, and the model with the best cost-performance tradeoff is then chosen. The hardest problems get the most capable models, as Anthropic's case study describes.